Beyond model endpoints, the IP allowlist (beta) of a Claude Platform organization reaches two more areas. It restricts UI access to the Claude Console, so people must connect from one of the organization's allowed IP ranges. It also applies to the Admin API and the Compliance API, on the condition that the key used covers only this organization. The separate IP allowlist of a Claude Enterprise organization applies to the Admin API and the Compliance API under that same condition.